**How do I add OpenTelemetry tracing packages for Claude in a .NET project?**

*C# dev here. What do I add with the dotnet CLI so the Anthropic client's requests show up as spans I can print?*

Install or upgrade the Anthropic C# SDK first, using the `Anthropic` package:

```bash
dotnet add package Anthropic
```

When the application doesn't use the OpenTelemetry SDK yet, run a second command to install it with a console exporter, the component that prints spans to the console:

```bash
dotnet add package OpenTelemetry.Exporter.Console
```

A project that already uses the OpenTelemetry SDK needs only the first command. The console exporter lets you see spans before you connect an observability platform, and you later replace it with an OTLP exporter that points to that platform.